**Since Rhizome AI covers the FDA so broadly, adverse event data must be in the standard FDA datasets, right?**

No. Rhizome AI's Claude Marketplace listing puts FDA adverse events, specifically the FAERS and MAUDE databases, among the 50+ additional databases that Enterprise accounts can search. The main FDA datasets include items such as approvals, DailyMed labels, guidance, recalls, and 483s and inspections, but FAERS and MAUDE are listed under the Enterprise heading. Health Canada is split in a similar way. Its approvals, assessment reports, guidance, regulations and clinical trials are in the main datasets, while its clinical study reports (PRCI) are in the Enterprise group.